The IT lead for a museum's audio-guide app proposes an alarm for silence: if a colleague promises to update a security sign-off by noon and no record of it shows up, the on-call phone rings.

That design is unreliable for Security posture activities from the Compliance API Activity Feed. An activity missing from your security information and event management (SIEM) system may simply be late. It may also correspond to a change that the feed does not record. Silence cannot tell those cases apart from nothing having happened.

Detection rules should fire on an activity that you stored, never on the absence of one. For example, this rule reacts to a stored record of an attestation (sign-off) ending automatically:

```sql
type == "org_security_control_attestation_updated"
AND action == "lapsed"
```

If the lead wants to know whether stored activities match reality, the separate technique is to check them against current Security posture results.